`{"type": "agent_toolset_20260401"}`, placed in an agent's `tools` list, provides the built-in tools in Claude Managed Agents (beta). These are the same tools that the Claude Agent SDK offers, but they execute inside the session sandbox and operate on `/workspace`. In the SDK they execute in your process and touch your filesystem. A Python agent definition that includes the toolset looks like this:

```python
agent = client.beta.agents.create(
    name="Task Runner",
    model="claude-opus-5-6",
    tools=[{"type": "agent_toolset_20260401"}],
)
```